**Who decides whether the fallback model sees older reasoning, the SDK or the API?**

*I assumed the SDK scrubs all thinking once it switches models.*

For ordinary turns, the Claude API decides. The client-side refusal fallback middleware (beta), which retries refused requests on models from your list, leaves thinking blocks alone in any history turn that has no `fallback` block. They pass through unchanged, and the API drops the ones that the fallback model can't read.

Only turns that contain a `fallback` block, the marker for a handover, follow separate rules. There, the C#, Go, and Java SDKs remove thinking blocks placed before the last `fallback` block. Python, TypeScript, Ruby, and PHP don't remove them, so leave them out yourself after a fallback partway through a stream.